A tabletop role-playing companion keeps long story threads with Claude. Its developer wants a link from each record of an Anthropic staff view straight to the whole thread, but the field that looks right never has a value.

That field is `resource_details.parent` on the `anthropic_access` event, which Access Transparency writes to the Compliance API Activity Feed when Anthropic personnel view covered content. It is intended for the identifier of the accessed content's parent, for example the conversation ID containing a message. For now it is `null` or left out entirely, and it stays so until resources with parents are supported.

Nothing is broken on the developer's side. The code should accept both a null value and a missing key, and work from `resource_details.id`, the identifier of the content itself (a string or null), to find the thread in the app's own data.